**Q: My MCP server offers a text document as a resource, and I'd love Claude to summarize it. Do I have to unpack the thing and rebuild it by hand in Python?**

No. The Anthropic Python SDK's `mcp_resource_to_content` helper converts a Model Context Protocol (MCP) resource into a Claude API content block. Read the resource with your initialized MCP session (`mcp_client` here), and put the converted block in the user message's `content` list beside your instruction. `client` is an `AsyncAnthropic()` instance.

```python
from anthropic.lib.tools.mcp import mcp_resource_to_content

resource = await mcp_client.read_resource(uri="file:///path/to/doc.txt")
response = await client.beta.messages.create(
    model="claude-opus-5-6",
    max_tokens=1024,
    messages=[
        {
            "role": "user",
            "content": [
                mcp_resource_to_content(resource),
                {"type": "text", "text": "Summarize this document"},
            ],
        }
    ],
)
```

The helper comes with the SDK's `mcp` extra, which requires Python 3.10 or later.